# Reading Text, Positions and Annotations with pdfjs-dist

PDF.js, distributed as `pdfjs-dist`, is Mozilla's JavaScript library for rendering PDFs in the browser. The REFERENCE.md file of the pdf skill in Anthropic's anthropics/skills repository also uses it to pull data out of a document. Its examples open a file with `pdfjsLib.getDocument('document.pdf')`, await the loading task's `.promise`, and visit each page with `pdf.getPage(i)`, counting from 1 up to `pdf.numPages`.

For text, each page's `getTextContent()` call returns an object with an `items` array. The characters of an item are in `item.str`, and joining those strings with spaces produces the page text. The same items carry layout data: x comes from `item.transform[4]`, y comes from `item.transform[5]`, and the size comes from `item.width` and `item.height`.

```javascript
import * as pdfjsLib from 'pdfjs-dist';

async function extractText() {
    const loadingTask = pdfjsLib.getDocument('document.pdf');
    const pdf = await loadingTask.promise;

    for (let i = 1; i <= pdf.numPages; i++) {
        const page = await pdf.getPage(i);
        const textContent = await page.getTextContent();
        const pageText = textContent.items
            .map(item => item.str)
            .join(' ');
        const textWithCoords = textContent.items.map(item => ({
            text: item.str,
            x: item.transform[4],
            y: item.transform[5],
            width: item.width,
            height: item.height
        }));
    }
}
```

Annotations and forms use the same page loop with a different call. REFERENCE.md awaits `page.getAnnotations()` on every page and logs three properties of each result: `annotation.subtype` as the type, `annotation.contents` as the content, and `annotation.rect` as the coordinates.

```javascript
const annotations = await page.getAnnotations();
annotations.forEach(annotation => {
    console.log(`Annotation type: ${annotation.subtype}`);
    console.log(`Content: ${annotation.contents}`);
    console.log(`Coordinates: ${JSON.stringify(annotation.rect)}`);
});
```